A paralegal with twenty minutes before a call asks an assistant inside Word to revise a supply agreement, sees a column of revisions appear, and is tempted to accept them all at once. The assistant is Claude for Word, the add-in that brings Claude into Microsoft Word on Pro, Max, Team, and Enterprise plans, and Anthropic's best practices for it say to always review tracked changes before accepting them.

In tracked changes mode, every edit Claude makes lands as a revision that can be accepted or rejected in Word's native review pane. The paralegal should step through the revisions there, read each one against the original wording, and accept or reject it individually. Claude for Word is not recommended for final client deliverables or counterparty sends without human review.